"Enroll 214 contacts in **Pricing Intent — Q4** (Outreach), sending from jane@acme.com. This sends real emails on the sequence's schedule. Go ahead?" That sample request shows the approval Claude is told to obtain from the seller before any run. One approval takes in who is affected (the audience, or its count and filter), which action, which destination, which sender and any edited messages, along with a statement of what is irreversible there. The requirement and the example come from contact-actions, a skill in the partner-built Common Room plugin in Anthropic's knowledge-work-plugins repository.